**`disabledMcpjsonServers` in Claude Code**

A `disabledMcpjsonServers` entry makes Claude Code reject a server from a project's `.mcp.json` by name. It's one of the ways to limit what runs on your machine before you use `claude -p` in a repository you didn't write. The limit matters because `claude -p` in a never-trusted folder otherwise connects `.mcp.json` servers without asking, approved or not.